A user who manages social accounts through Antwork may want a scorecard, a health check or a complete audit of that presence. Such a review looks at areas including content quality, posting cadence, voice consistency and engagement performance. In the Antwork plugin for Claude, this request belongs to the `antwork-audit` skill.